Cloud recording is worth considering for mobile apps in place of raw capture, says the Zoom plugin's Raw Recording guide, which lists battery and performance concerns for Android matching those on iOS. An Android app that does process raw Zoom video gets each YUV frame as a `ZoomVideoSDKVideoRawData` object in a Kotlin override:

```kotlin
override fun onRawDataFrameReceived(rawData: ZoomVideoSDKVideoRawData) {
    // Process YUV frame
}
```

That override belongs to a `ZoomVideoSDKRawDataPipeDelegate`, registered by calling `setDelegate` on a `ZoomVideoSDKVideoCanvas`.